**Shape of `McpServerToolPolicy` (TypeScript Agent SDK)**

`McpServerToolPolicy`, the per-tool policy entry for an in-process MCP server, has one required field and two optional ones:

```typescript
type McpServerToolPolicy = {
  name: string;
  permission_policy?: "always_allow" | "always_ask" | "always_deny";
  org_max_permission?: "allow" | "ask" | "blocked";
};
```

The `name` field takes the tool's bare name exactly as it was passed to `tool()`, with no `mcp__<server>__` prefix. Using a list of these entries requires Agent SDK v0.3.301 or later and Claude Code v2.1.301 or later.